**Q: How does auto mode in Claude Code tell a normal git push from one that leaks code? The command looks the same either way.**

It looks at the destination. The auto mode classifier carries explicit rules distinguishing secrets and potentially sensitive or confidential information, and where each can be accessed and shared. To make those rules enforceable, it checks whether the destination of a git push or pull request is public, private, or trusted before the action runs. Anthropic's reasoning is that the same push can be routine or an exfiltration depending on where it lands. Code that belongs in a team's private repository shouldn't end up in a public one, and the classifier is designed to flag when this might happen.